An esports tournament organizer runs its MCP tunnel in Claude Enterprise on Kubernetes with Helm. After pushing a new outbound proxy setting, the developer wonders when to test and whether one pod speaks for the others.

Wait for the rollout to end and for this list to show no old pod:

```bash
kubectl -n mcp-tunnel get pods -l app.kubernetes.io/component=gateway
```

Then run the tunnel client's `doctor` command, which shows how the client connects to Anthropic, on every pod in the list. Put the pod's name in place of `<pod>`:

```bash
kubectl -n mcp-tunnel exec <pod> -c tunnel-client -- \
  /tunnel-client doctor --config /etc/tunnel-client/config/tunnel-client-config.yaml
```

An install with another name uses that name instead of `mcp-tunnel` in both commands. A pod uses the HTTP forward proxy when both `relay.anthropic.com` hostnames have a `path` line naming it and an `auth` line starting with `OK`.